**Questions admins ask about Teams and calendars in Claude's Microsoft 365 connector**

*Which permissions let Claude read Teams?* Chat.Read and ChatMessage.Read read chat messages, Chat.ReadBasic reads chat metadata, and ChatMember.Read reads information about participants. For channels, Team.ReadBasic.All reads team names and descriptions, Channel.ReadBasic.All reads channel names and descriptions, and ChannelMessage.Read.All reads channel messages.

*How does Claude find colleagues and calendar events?* People.Read finds people in the organization, for example to start a chat, and User.ReadBasic.All reads basic profiles of all users. Calendars.Read covers events, and Calendars.Read.Shared adds calendars shared with the user.

*We granted consent. Why can't Claude read meeting transcripts?* The connector requests OnlineMeetings.Read and OnlineMeetingTranscript.Read.All, but by default Microsoft keeps apps away from Teams transcripts whatever permissions they hold. In the Teams admin center, a Teams admin goes to Meetings > Meeting settings and turns on Microsoft Graph access under Transcript API access. For speaker attribution, the admin selects "Configure" and turns on Include speaker attribution, which is off by default as well.

*Why does a Teams tool return a 403 "Missing scope" error?* Team.ReadBasic.All, which Claude needs to list the teams a user belongs to, was added to the permission set, and a tenant that consented earlier doesn't have it. A Microsoft Entra Global Administrator has to repeat the manual admin consent steps in Microsoft Entra ID.

*Can someone reconnect through Claude instead?* No. After a tenant has approved the connector, connecting again shows no consent screen, so the permission isn't added.

*Does repeating consent change anything else?* It grants the connector's full current permission set, including write permissions. Any write permission that was deliberately revoked has to be revoked again afterward.